**Organization controls and usage visibility for Claude Code subscribers**

An organization that wants organization-level control over Claude Code and visibility into its usage, with members signing in through claude.ai accounts, needs a Team or Enterprise plan. Those two plans carry SSO, server-managed settings, and the analytics dashboard and contribution metrics. Pro, Max, and Ultra subscriptions include none of these. On Enterprise, the HIPAA configuration switches off some plan features in the organizations where it applies.